Priya runs platform engineering at a logistics firm, and one Monday she finds a workspace that nobody on her team remembers setting up. She wants to know whether someone built it on purpose or whether it appeared on its own.

The Claude Compliance API activity feed can answer that. She calls `GET /v1/compliance/activities`, which lists activities for her tenant, and filters to workspace creation:

```
GET /v1/compliance/activities?activity_types[]=platform_workspace_created
```

Each `platform_workspace_created` activity may carry an optional `source` field. A value of `claude_code_sign_in` means the workspace was created automatically because the actor signed in to Claude Code. For any other creation the field is absent, so her script should handle a missing `source` without failing. The schema also lists `unspecified` as a possible value. The `actor` on the same activity tells her whose sign-in or action produced the workspace.